**Q: We'd like to pull the text of what was said in a Zoom meeting. I looked for a "transcripts" category in the Meetings API and didn't see one. Where is it?**

Transcript operations sit under the Cloud Recording tag. The Zoom Meetings API inventory in the partner-built Zoom plugin (anthropics/knowledge-work-plugins) shows two operations on one path:

```
GET    /meetings/{meetingId}/transcript
DELETE /meetings/{meetingId}/transcript
```

The GET request gets a meeting transcript, and its operation ID is `GetMeetingTranscript`. The DELETE request deletes a meeting or webinar transcript, and its operation ID is `DeleteMeetingTranscript`. The path segment is the singular `transcript`, placed directly after the `meetingId`, and both operation IDs begin with a capital letter.